# Watches in Claude Code: what Claude does and what stays with you

A watch is the stage of Claude Code's pull request workflow in which Claude keeps working on an open pull request. It starts after the review that `/ship` runs, or when you type `/steward`. The work happens inside your own Claude Code session, and you check or stop it at that session's prompt. Claude has no separate identity here: it uses your sign-ins, so reviewers see its activity under your name.

The permission mode decides how independently Claude works. In auto mode, Claude can do the following without asking:

- work on findings from its review that it judges to be problems
- post a single comment that summarizes the review
- push commits to your branch
- merge the base branch into your branch, for example to clear a conflict
- work on failing checks, and re-run failed ones on most hosts
- reply to review comments, resolve threads, and, on GitHub, re-request reviews

In Manual mode and `acceptEdits` mode, Claude waits at each prompt.

Merging the pull request is your job. Claude can tell you in the session that checks pass and comments have answers, and then you merge. Your permissions and the repository's branch rules determine what is able to merge.

Some developers want to read the findings, or a reviewer's comment, before Claude acts on them. Send a message such as this one while the review is still running:

```text
From now on, don't push code changes or reply to reviewers without asking me first. Show me the review findings and wait.
```

Claude Code doesn't enforce that message. It is a request made to Claude and has no effect as a setting.